`server_timeout` is the stop reason tied to Resumable Messages, a Claude API feature that is in beta. Once the feature is enabled, a request that reaches the server's time limit finishes as a 200 response with `stop_reason: "server_timeout"` in place of a `timeout_error`. Some exceptions to this behavior exist. The feature is intended for requests that can reach that server limit.